When the label printer in a warehouse app times out, the developer's exception handler marks the tool's answer as a failure and sends it back blank. Claude never gets to react, because the whole request is refused before Claude is called.

The Claude Messages API requires a failed tool result to explain itself. A `tool_result` block counts as failed when it has `status: "failed"` (the async tools field) or `is_error: true`. If such a block has no `content`, or its `content` is empty, the API returns a 400 `invalid_request_error` with the message ``content cannot be empty if `is_error` is true``. The message names `is_error` even when the block used `status: "failed"`.

The handler should write what failed into `content`, for example, "The label printer at dock 3 timed out."